Programmatic tool calling in the Claude API Java SDK is non-beta and uses three types: `CodeExecutionTool20260120`, `Tool` and `ContentBlockParam`. Two builder calls complete the setup. One goes on the tool and lists code execution as an allowed caller, and the other goes on the next request and passes the container id from the earlier `response`.

```java
// on the tool
.addAllowedCaller(Tool.AllowedCaller.CODE_EXECUTION_20260120)
// on the next request
.container(response.container().get().id())
```